`multiagent` is the field that turns a Claude Managed Agents agent (beta) into a coordinator, an agent that delegates work to other agents within one session. It sits at the top level of `agents.create()` and `agents.update()`, alongside `name`, `model` and `tools`, and is never placed inside `tools[]`. The block's type is `multiagent_20261001`, and its `subagents.predefined_agents` list holds as many as 20 roster entries. A Python value for the field looks like this:

```python
multiagent={
    "type": "multiagent_20261001",
    "subagents": {"type": "enabled", "predefined_agents": [reviewer.id]},
}
```

Amazon Bedrock accepts only the older `coordinator` type in this field.